**Foundation 365 versus Foundation Finance in Litera's Claude connector: which handles what?**

Foundation 365 covers clients and matters. With it, a user of the Litera connector for Claude can list clients, search matters, and understand relationships. Foundation Finance covers money questions: a user can ask about collections, billing, and other financial data. A question such as which matters the firm has for a client points toward Foundation 365, while a question about collections points toward Foundation Finance. They are separate requirements as well, since each set of tools needs the matching Litera Foundation product. The firm's tenant administrator also decides which capabilities are enabled.